**Q: Weird one: the console on our self-hosted Claude Managed Agents server labels my agent Paused, but its sessions say Idle. Did the pause skip them?**

That combination is known behavior. The console on your server can show the agent's sessions as **Idle** even while it labels the agent **Pausing…** or **Paused**. An **Idle** label therefore doesn't mean that the pause missed the session.

To confirm the pause, look at the agent's `status.type` through the API. In Python:

```python
client = Anthropic()

agent = client.beta.agents.retrieve("agent_local_011CYm1BLqPXpQRk5khsSXrs")
print(agent.to_dict().get("status"))
```

Use your agent's ID and repeat until the type is `paused`, usually within 30 seconds. A pause ends the sandboxes of idle sessions as well as active ones.